`CLAUDE_CODE_OTEL_CONTENT_MAX_LENGTH` caps the length of the OpenTelemetry attributes in which Claude Code carries content: model responses, tool content, system prompts and raw API bodies. The limit is counted in UTF-16 code units and includes the truncation marker. Its default is 61440, which is 60 KB. Lowering it cuts telemetry volume. Raise it only if your telemetry backend accepts attribute values larger than 64 KB. The variable requires Claude Code v2.1.214 or later.

```bash
export CLAUDE_CODE_OTEL_CONTENT_MAX_LENGTH="30720"
claude
```